# Worked example: sizing a list in a Claude Code mod's pane

A developer's Claude Code mod, written in JavaScript, shows a list of items in a pane and should fit the space available. The mod draws from a `ui.render` hook, which returns a tree of elements for a render site, meaning an extension point in the interface. The site arrives as `e.component`, and here the value of interest is `Pane`.

**Width.** The tree is drawn to `e.props.bodyColumns`, the prop to use for a `Pane` or the band.

**Height beside the transcript.** With `e.props.placement` equal to `'dock'`, `e.props.scroll.bodyRows` counts the rows the pane offers the tree. In this fragment of the hook body, `items` is the mod's own array, drawn at one row per item:

```js
const width = e.props.bodyColumns;
let shown = items;
if (e.props.placement === 'dock') {
  shown = items.slice(0, e.props.scroll.bodyRows);
}
```

Suppose there are 30 items and `bodyRows` is 18. The fragment keeps 18. Without the trim the tree would be taller than the pane and would scroll as a whole.

**Height above the prompt.** When the placement is `'inline'`, the pane expands with the tree until it reaches a limit, and `bodyRows` reports that limit. A short list gets a short pane. The `rows` field of `$.ui.open` requests another limit.

**Why not `e.viewport`?** It holds `columns`, `rows` and `isFullscreen`, but in the terminal and the Desktop app its `rows` measures the entire window. In those two apps it is also missing until the window has been measured.